Teams that call Claude with cURL can get guidance on the Messages API and on Claude Managed Agents (beta), but there is no tool runner material for them, because the tool runner doesn't apply to cURL. Developers writing Ruby, PHP, Java, Go, C#, TypeScript or Python get all three topics, including the tool runner, which is in beta in each of those languages. That language coverage belongs to the `claude-api` skill, Anthropic's open-source Agent Skill for building on the Claude API.